A feature that users rely on today might be switched off, or work differently, after their organization brings its own key for encrypting certain stored Claude data. No single list of such features applies everywhere, because the product in use, such as Claude Platform or Claude Enterprise, determines which ones are affected. Looking this up for the right product belongs before setup of customer-managed encryption keys (CMEK), since an attached key can't be removed or replaced.